**Setting or omitting `TUNNEL_ID`**

`TUNNEL_ID` has two states in a programmatic-access install of MCP tunnels on Claude Platform (research preview). Unset, it leads the setup component, the container that provisions the deployment, to create a tunnel. Set to a `tnl_...` value, it attaches the deployment to a tunnel already created in the Claude Console.

```bash
# export TUNNEL_ID=tnl_...   # set to attach to an existing tunnel
export ANTHROPIC_FEDERATION_RULE_ID=fdrl_...
export ANTHROPIC_ORGANIZATION_ID=00000000-0000-0000-0000-000000000000
```

With the first line left commented out, a first run of setup creates the tunnel.